A call to `validate()` fits at the end of a Messages request chain in the Anthropic Java SDK, and the result can be assigned straight to a `Message` variable. The method checks upfront that the Claude API response is completely well-typed.

```java
import com.anthropic.models.messages.Message;

Message message = client.messages().create(params).validate();
```

In this snippet `client` is an `AnthropicClient` and `params` is a `MessageCreateParams`. A per-request alternative exists as well: build `RequestOptions.builder().responseValidation(true).build()`, using the class `com.anthropic.core.RequestOptions`, and supply it as the second argument of `create()`.